In the Claude Console, **Archive** does two things to an MCP tunnel on Claude Platform: it stops the tunnel from accepting connections immediately, and it does so permanently. An MCP tunnel, a feature in research preview, carries traffic to MCP servers running in your private network. Because the change can't be reversed, confirm that no Claude Managed Agents session or Messages API integration still needs the servers behind the tunnel before you archive it.